The Grafana MCP Server, a Claude marketplace plugin that gives access to Grafana, includes five tools named for dashboards, folders and snapshots. Two are dashboard tools, `get_dashboard_by_uid` and `get_dashboard_panel_queries`. One is a folder tool, `create_folder`. The remaining two, `create_snapshot` and `delete_snapshot`, deal with snapshots. Dashboards come first among the areas named in the plugin's description on claude.com.